**Scope and values of `requiredMinimumVersion` and `requiredMaximumVersion`**

`requiredMinimumVersion` and `requiredMaximumVersion` set the oldest and newest Claude Code versions allowed to start, and both take effect only in managed settings. Claude Code ignores them anywhere else and gives no warning. Each accepts a three-part version string such as `"2.1.285"` or `"2.1.345"`, and a value that isn't a valid version is ignored. Both are unset by default, so no floor or ceiling applies. They require Claude Code v2.1.163 or later.